A file that Claude handed to a user can outlive its chat in a Claude Enterprise organization. One cause is sharing: some other chat or project in the organization uses that file. The other is age: anything Claude gave before October 8, 2026, can survive regardless of the deletion method. Outside those cases, the unified Claude experience removes nearly all such files along with the chat, including when the chat is removed with the Compliance API's Delete chat endpoint.